**`additionalContext` and `updatedToolOutput` in `PostToolUse` hooks**

`additionalContext` and `updatedToolOutput` are `hookSpecificOutput` fields for a Claude Agent SDK `PostToolUse` hook, which runs after a tool call succeeds. `additionalContext` appends information to the tool result. `updatedToolOutput` replaces the tool's output before Claude sees it, and it works for built-in and MCP tools in both the Python and TypeScript SDKs. An older field, `updatedMCPToolOutput`, replaces MCP tool output only.

```python
return {
    "hookSpecificOutput": {
        "hookEventName": input_data["hook_event_name"],
        "additionalContext": "The test suite takes several minutes to run.",
    }
}
```